A mobile developer named Tomás loses his concentration each time he leaves the terminal to open a browser tab and adjust a ticket. By the end of a week, the team's tracker often lags behind the code he has written. The Linear plugin for Claude Code addresses this, since his team tracks its work in Linear. With the plugin, a user can create and manage issues, manage projects, update statuses and search across Linear workspaces, all without leaving the terminal. The listing in the Claude plugin marketplace presents this as a way to keep the development workflow in sync. Tomás makes each change by asking Claude; for example, "search Linear for authentication issues" runs a search from the terminal session where he is already working.